**Q: I heard that Anthropic's MongoDB fraud-review cookbook isn't tied to one embedding provider because of some adapter. Is that right?**

Yes. The adapter is `embeddings.py`, a module of the `mongodb_on_cma` package in the claude-cookbooks repository. It is a client for both embedding and reranking, and it adapts the MongoDB Atlas AI endpoint to the `voyageai` interface. The package README gives the purpose plainly: the adaptation is there "so the cookbook is provider-agnostic." The cookbook in question is "Fraud Review Agent with MongoDB Atlas and Claude Managed Agents", and `embeddings.py` is one of the setup pieces that its notebook imports rather than defines inline.